With `clear_at_least`, Claude API context editing (the clearing of old tool uses or thinking) gets a floor: a clear has to remove at least that much or it is skipped. The floor matters because each clear rewrites the cached conversation, so a clear should remove enough to be worth the cache write. It works best alongside a trigger set high enough that clears stay infrequent, producing a few large batches in place of a clear on every turn.